The local build of the Claude Agent SDK for Python normally downloads the Claude Code CLI for your platform before bundling it in the wheel. To reuse an existing CLI and avoid that download, run `python scripts/build_wheel.py --skip-download`. If you want the bundled CLI cleaned up once the build is over, the command is `python scripts/build_wheel.py --clean`.